Active (latest) is the status of Claude Sonnet 5.6, which was released on December 21, 2026. Its retirement is set for no sooner than December 21, 2027, which is an earliest possible date and not a scheduled shutdown. October 2026 is both its training data cutoff and its reliable knowledge cutoff, the latter meaning the date through which the model's knowledge is most extensive and reliable.